**Decision guide: where should Node.js come from for Anthropic's claude-code devcontainer feature?**

The claude-code feature in anthropics/devcontainer-features installs the Claude Code CLI and depends on Node.js and npm. Node.js can be supplied by the base image, by the Node.js feature in devcontainer.json, or by the claude-code feature's own attempt at automatic installation. These questions help to pick among the three.

*Is the container based on a Node.js image, or does it otherwise have Node.js installed?* Then the Node.js feature isn't needed, and this configuration is sufficient:

```json
"features": {
    "ghcr.io/anthropics/devcontainer-features/claude-code:1": {}
}
```

*Does the container come with nvm pre-installed?* The claude-code feature can again be used directly, and it will work with the existing Node.js installation.

*Is it an ordinary setup with neither?* Anthropic's notes recommend, for most setups, naming both features explicitly:

```json
"features": {
    "ghcr.io/devcontainers/features/node:1": {},
    "ghcr.io/anthropics/devcontainer-features/claude-code:1": {}
}
```

*Should the claude-code feature install Node.js itself?* It can try, subject to three points:

- The installation is best-effort.
- The systems listed as working are Debian/Ubuntu, Alpine, Fedora, RHEL and CentOS.
- The version installed is Node.js 18.x, a compatible LTS release.

As an example, a team with an Alpine image that lacks Node.js is on a listed system, so automatic installation is open to it and would use Node.js 18.x. The same team could follow the recommended configuration and add `ghcr.io/devcontainers/features/node:1` explicitly.